**One slow tool holds Claude up under the runner**

If an agent built on the beta SDK tool runner calls a tool that takes a long time, Claude waits until that tool's result comes back. That is how the runner treats every tool. To have Claude keep working in the meantime, write the tool-use loop by hand and use the Messages API feature designed for the purpose, async tools, which the runner doesn't support.